**Anthropic SDK for Go**

The Anthropic SDK for Go is a library that gives Go applications access to the Claude API. Its code lives in the repository anthropics/anthropic-sdk-go. A Go program imports the library, creates a client with `anthropic.NewClient`, and sends requests through that client, for example with `client.Messages.New`. Building with it takes Go 1.25 or later.

```go
import (
	"github.com/anthropics/anthropic-sdk-go/v2" // imported as anthropic
)
```